The Speko plugin in the Claude marketplace handles narration in three steps: the user pastes a script, picks one of 100+ voices, and gets the audio file back. Speko's listing suggests a first thing to type after connecting, "Narrate this paragraph in a calm voice.", which makes narration the recommended starting point for trying the plugin.